# Questions and answers: credentials inside cma-dispatcher sandbox pods

`cma-dispatcher` alone holds the CMA environment key. Each sandbox pod has a `fetch` container, which collects the work item, and a `worker` container. The preflight checks inspect the SandboxTemplate for credential exposure, with different rules for the claim path (`sandbox_claim`) and the direct path (`direct`).

**Which rules do both paths share?** The pod leaves `shareProcessNamespace` unset or false and sets `automountServiceAccountToken: false`. The template has `fetch` and `worker` containers. No container reads a Secret of type `kubernetes.io/service-account-token`. Only `fetch` may set `CMA_DISPATCHER_URL`, `CMA_SA_TOKEN_FILE` or `CMA_CA_FILE`.

**Is a projected service-account token allowed?** On the claim path it is required: `fetch` must mount the projected token volume. On the direct path no volume may project a service-account token, a ClusterTrustBundle or a PodCertificate.

**Can an init container mount the claim-path token under another volume name?** No. Any other container mounting that volume or the CA fails the check, whatever the volume is called.

**What if the direct-path check cannot read a Secret?** It assumes the worst. An unreadable Secret or ConfigMap counts as carrying the environment key, and an unreadable Secret also counts as a service-account-token Secret.

**Where does the direct-path check look for the key?** In an env of that name, a valueFrom, an envFrom, and mounted Secrets or ConfigMaps. For token Secrets it covers mounts, envFrom and env valueFrom.

**What else does the direct-path template check demand?** Volumes are limited to emptyDir, configMap, secret, persistentVolumeClaim, and projected volumes with a configMap or secret source, never hostPath. All containers, init containers too, need cpu and memory limits.